`session_ids` is the array inside the `sessions` input of a Claude Managed Agents dream, a research preview job on the Claude API that reorganizes an agent's memory store. It must list from 1 to 100 sessions. The dream's pipeline mines those past transcripts for patterns and insights and folds what it finds into the output memory store. In Python the entry looks like this:

```python
{"type": "sessions", "session_ids": [session_a, session_b]}
```